The "Workflow Pattern" in the plugin-dev plugin's command-development skill is a Claude Code slash command for handling a pull request. It expects a PR number as its argument and allows `gh` commands plus the Read tool. The first step fetches the PR inline with `gh pr view`; the remaining steps review the changes, run checks, and approve or request changes.

```markdown
---
description: Complete PR workflow
argument-hint: [pr-number]
allowed-tools: Bash(gh:*), Read
---

PR #$1 Workflow:

1. Fetch PR: !`gh pr view $1`
2. Review changes
3. Run checks
4. Approve or request changes
```